**Q: How long is the AI Fluency foundations course on Claude Academy, and do I get anything for finishing?**

Claude Academy lists "AI Fluency: Framework and foundations" at 4 hours, with 1 quiz. Once you have finished the course, you have the opportunity to take a final assessment and earn a completion badge. So the order is to work through the material on the 4D framework (Delegation, Description, Discernment, and Diligence) first, and then take the final assessment if you want the badge.